After a protocol has been assembled with the clinical-trial-protocol skill from anthropics/healthcare, its individual parts are still available as separate markdown files. Sections 1-6 stay in `waypoints/02_protocol_foundation.md`, Sections 7-8 in `waypoints/03_protocol_intervention.md`, and Sections 9-12 in `waypoints/04_protocol_operations.md`. These inputs survive because the step that combines them, Step 5 (Concatenate Final Protocol), lists them as preserved files.